**How can I count the unfinished runs in a hillclimb v2 state file?**

Look for the presence of the `status` key. In hillclimb's `state.json` (schema v2), each run of a variant on a case is a `RepResult`, and `status` appears on it only when the run ended in some state other than `'ok'`. The value is a string, `'truncated'` being one example, and such a rep has an empty `scores` object. Runs that finished `'ok'` carry no `status` key at all, so a filter like "status is not ok" will also match them if a missing value counts as different.

```json
[
  { "rep": 0, "scores": { "helpful": 8 } },
  { "rep": 1, "status": "truncated", "scores": {} }
]
```

Here one of the two reps is unfinished.